**Credential masking and who receives the fields**

Credential masking in Claude Code v2.1.234 or later doesn't change who receives the `description` and `input_preview` fields of a channel permission request. Whatever stays unmasked goes only to servers you opted in with `--channels` or the development flag. A channel is an MCP server that can relay tool approval prompts, and the feature is in research preview. Treat both fields as untrusted unless you control the client fleet.